`MessageParam::user("...")` creates the new user turn when a conversation continues in Anthropic's beta Rust SDK for the Claude API, and `add_message` attaches it to the params. Claude's returned `message` is added first, so the call appears twice in a chain.

```rust
let params = params
    .add_message(message)
    .add_message(MessageParam::user("And what about Italy?"));
```

Skip adding the reply if it is empty, refused or cut off in a tool call.